**Is there something on the Claude marketplace that lets Claude automate things on my Mac?**

Yes. The Claude marketplace lists a plugin called Control your Mac, at claude.com/marketplace/plugins/control-your-mac. Its one-line description reads "Execute AppleScript to automate tasks on macOS." The plugin works by running AppleScript commands through `osascript`, and those commands are what carry out the automation. The listing describes the plugin as enabling automation of tasks on macOS systems, so macOS is the platform that it is meant for. The marketplace page has an "Add to Claude" link for adding the plugin.